**Glossary: the vocabulary of sign-in connections**

These terms apply to apps that let users sign in with Claude and request only sign-in scopes.

**Beta Service.** The status of signing in with Claude. It is prerelease software, provided under the developer's agreement with Anthropic (the Commercial Terms of Service, for example) and the Service Specific Terms. Endpoints, parameters and behavior may change, and it might not be suitable for production use.

**Sign-in connection.** The record that an app and a user's Claude account are linked on a lasting basis. While it exists, the app can get new ID tokens and the user does not have to sign in again. Its owner is the user, not an organization, and a user has at most one per app.

**Refresh token, access token, ID token.** Tokens from the sign-in that created the connection, and from every refresh afterward, belong to the connection. They behave differently once it ends:

- The refresh token stops working immediately.
- The access token stops within a few minutes.
- The ID token remains valid until its expiry, 10 minutes after issue.

An unlink meant to contain a leaked token therefore leaves a short window open.

**`individual`.** The type shown for a sign-in connection in **Linked customers**, the part of an OAuth app's **Overview** tab in the Claude Console that lists active connections of every type. The row does not say which user it represents.

**Connection ID.** The connection's identifier, such as `ocon_01HV9Z`. The **User events** tab displays it beside each sign-in that has one, going back 28 days.

**Identity.** The field on **User events** that holds the `sub` from the user's ID token claims, provided the sign-in used the `openid` scope.